**What a DELETE to `/v1/compliance/apps/projects/documents/{document_id}` does**

Sending an HTTP DELETE request to the host `https://api.anthropic.com` at the path below permanently hard-deletes the project document whose ID fills the last path segment:

```
/v1/compliance/apps/projects/documents/{document_id}
```

That combination of method and path is the Delete project document endpoint, one of the Compliance API endpoints in the Claude API. It exists to delete project documents for compliance purposes, so a successful call removes the document for good.